Someone at a conference told a junior investment banking associate that Claude has a ready-made agent for putting pitchbooks together, and back at her desk she does not know where to look for it. The place is the financial services marketplace. That is where Anthropic says its ten financial services agent templates are found, following their announcement in the Claude changelog on May 5, 2026. The templates are ready-to-run agents for time-consuming finance work, and the one she heard about is Pitch builder, which is listed alongside KYC screener, Month-end closer and others. Each template is offered as a plugin for Claude Cowork and Claude Code on all paid plans, and as a cookbook for Claude Managed Agents for programmatic use. Her next step is to open the financial services marketplace and look for Pitch builder.